**Checklist for the Claude side before we start CMEK with AWS KMS? Who on the team can do it?**

Three things must already be true of your organization before you set up customer-managed encryption keys (CMEK) with AWS KMS:

- CMEK is turned on for the organization.
- The Compliance API is on.
- Anthropic has approved the organization for Access Transparency.

The required role depends on the product. On Claude Platform, the person doing the setup in Claude must be an Organization Admin. On Claude Enterprise, that person must be an Owner or Primary Owner. These are roles in Claude, separate from the AWS permissions needed to create the key and set its policy.